**There are already public finance benchmarks out there. What do people in the field think they miss?**

They miss the judgment that comes before the calculation. Anthropic's article "How to evaluate new models" says public finance benchmarks usually test a sub-skill or a final number, with the source text handed to the model. Alex Wang, Applied AI at Rogo, which operates an AI platform for financial firms, said: "Finance holds its people to a higher bar." He continued: "Judgment in finance is exercised even before the core analysis begins, from determining the appropriate sources, whether filings, transcripts or market data, to reconciling the nuances specific to each company or transaction." To replicate that work, Rogo built its own benchmark, BigFinance Bench.